**Who controls which check: trust in Claude Platform OAuth**

In Claude Platform OAuth (beta), verification runs in two directions. `auth.claude.com` decides whether a caller is the app, and the app decides whether a callback belongs to a request that it started.

*Checks on the app's credential.* The app proves its identity with a client assertion, a JWT from its identity provider. The server accepts signatures from the `RS`, `ES` and `PS` families at 256, 384 or 512, which is the list used for Workload Identity Federation. It turns away the HMAC algorithms `HS256`, `HS384` and `HS512`, the value `none`, and every other algorithm. The header's `kid` selects a key from the JWKS, the provider's key set, and when that key declares an `alg`, the assertion must have been signed with it. The set as a whole becomes unusable if even one signing key has no `kid`.

*Checks that the developer configures.* The `sub` claim names the app's back end. When the app's settings define a subject pattern, `sub` has to match it. This setting deserves attention because `auth.claude.com` accepts any JWT from the provider that satisfies the subject pattern and the claim conditions. Suppose that one provider issues tokens to both a billing service and a reporting service: a pattern broad enough to cover both lets either one's JWT pass that check. Narrowing the pattern and the conditions reduces the set of JWTs that can act as the app.

*Checks that the app performs.* On the approval callback, the app compares `state` with the value it sent. It also requires `iss` to be present and to equal `https://identity.anthropic.com/users`, a host distinct from `auth.claude.com`. The remaining parameter, `code`, goes to `https://auth.claude.com/v1/oauth/token` for exchange.